Drafting a syllabus, designing an assignment that requires original thinking, and working out ahead of class where students will probably get stuck are three teaching tasks Anthropic highlights for university faculty. The stated aim is richer course materials in less time, with the instructor's expertise as the starting point instead of a blank page. Anthropic lists these on its higher education page as ways faculty can use Claude.